Step 5, "prove append-only," of Access Transparency log verification (beta, Compliance API) branches on how the new checkpoint's tree size relates to the size you saved. A smaller size is a failure. An equal size passes only if the two root hashes match. A larger size calls for verifying the RFC 9162 consistency proof, which leads from your saved size and root hash to the new size and root hash.